**Reviewing a pull request that sets our model to `claude-sonnet-5-6`. Before I approve, where can I learn how Claude model names and versions actually work?**

Claude Platform's "Model IDs and versioning" page is the place: https://platform.claude.com/docs/en/about-claude/models/model-ids-and-versions. It explains three concepts, namely model IDs, aliases and pinned snapshots. The string in your pull request is the model ID for Claude Sonnet 5.6 on the Claude API. Check the target platform during the review too, since the ID isn't the same everywhere. Amazon Bedrock (bedrock-runtime) uses `global.anthropic.claude-sonnet-5-6`, while Microsoft Foundry, Claude Platform on AWS and Claude Models on Google Cloud (both Google managed and Anthropic managed) use `claude-sonnet-5-6`.